# Decision guide: something is blank or misplaced in a Zoom Video SDK web session

The join succeeded, but the page does not show what it should. The troubleshooting guide in the Zoom plugin for Claude (anthropics/knowledge-work-plugins) separates several such cases for the Zoom Video SDK for web, and each has its own cause.

**Is all media flaky or blank, on Firefox?** Look at the Content Security Policy. It may be blocking the WebAssembly execution that `js_media.min.js` relies on. Put `'wasm-unsafe-eval' 'unsafe-eval'` in `script-src`, keep the required Zoom domains there, and allow `worker-src blob:`.

**Is only the screen share failing or empty?** The element handed to `startShareScreen()` is of the wrong type. Ask `stream.isStartShareScreenWithVideoElement()` before sharing. When it returns true, supply a video element, cast in TypeScript as `video as unknown as HTMLCanvasElement`. When it does not, supply a canvas.

**Did a customer move from a custom waiting room to the main session and never see the advisor?** Three causes are likely. The advisor's `bVideoOn` may be false, meaning no video is being published. Event listeners may have raced during the rejoin from waiting to main. Or the app may have tried to attach video too early, while the stream was still becoming ready.

**Is the user's own video visible but far down the page rather than in its tile?** The container's CSS and DOM do not match the elements the SDK inserts. Use `video-player-container` as the mount, and give the `video-player`, `canvas` and `video` elements inside it these rules:

```css
width: 100%;
height: 100%;
display: block;
```